A freelance developer, Tomás, tells Claude that a client wants "Zoom inside their website." He has not yet worked out which of Zoom's developer products that means.

The partner-built Zoom plugin for Claude, in the anthropics/knowledge-work-plugins repository, has guidance for this moment. Its `ui-toolkit/web` skill is background reference for the Zoom Video SDK UI Toolkit, a prebuilt video interface for the web. The skill's opening lines say: "Prefer `choose-zoom-approach` first when the user might still need Meeting SDK instead."

The Zoom Meeting SDK and the Video SDK UI Toolkit are different options, and Tomás's request does not yet rule out the Meeting SDK. The skill therefore directs Claude to the `choose-zoom-approach` skill first. The `ui-toolkit/web` reference is meant for later, after routing to a web video workflow where prebuilt UI is wanted.